**Our Claude org has HIPAA readiness set up and nobody can find skills. Are they banned for us?**

A friend at another company says skills just worked for their Team plan on day one, so I figured ours must be permanently blocked.

They aren't blocked, only disabled to begin with. For Claude organizations with HIPAA readiness or other regulated configurations, both skills and skill sharing are off by default, and an admin can enable them.

Your friend saw the standard Team plan defaults, where skills are enabled at the organization level and the Skill sharing toggle starts on. Ask your admin to turn on skills, and skill sharing too if you want to pass skills to colleagues. Skills also require code execution to be enabled.